The VS Code extension and the JetBrains plugin are what you use to run Claude Code inside VS Code or a JetBrains IDE. Neither one is a Claude Code plugin, even though the JetBrains one has "plugin" in its name. A Claude Code plugin is a different thing: a directory of skills, agents, hooks, MCP servers, or other components that Claude Code itself installs and loads.